**Migration checklist: moving a translation script onto Message Batches (Python)**

A script that sends product descriptions to Claude Opus 5.6 one request at a time can be converted to the Message Batches API, which handles Messages API requests asynchronously for 50% of standard prices on all token usage. The conversion has four steps.

1. **Audit the parameters.** Remove `stream`, `speed` and `fallbacks`, and make sure that no request sets `max_tokens: 0`, because a batch request can't carry any of these. Async tools, meaning the wait tool or `status` on a `tool_result`, are unavailable too. Vision, tools, caching and most other Messages API features can stay.
2. **Add two imports.** `MessageCreateParamsNonStreaming` comes from `anthropic.types.message_create_params`, and `Request` comes from `anthropic.types.messages.batch_create_params`.
3. **Wrap each call.** The former arguments become the `params` of a `Request`, next to a `custom_id` that labels the item.
4. **Submit once and keep the ID.** The create call returns a batch object, not the translations.

```python
import anthropic
from anthropic.types.message_create_params import MessageCreateParamsNonStreaming
from anthropic.types.messages.batch_create_params import Request

client = anthropic.Anthropic()

descriptions = ["Waterproof hiking boot", "Cast iron skillet"]

message_batch = client.messages.batches.create(
    requests=[
        Request(
            custom_id=f"product-{i}",
            params=MessageCreateParamsNonStreaming(
                model="claude-opus-5-6",
                max_tokens=16000,
                messages=[{"role": "user", "content": f"Translate into French: {d}"}]
            )
        )
        for i, d in enumerate(descriptions)
    ]
)

print(message_batch.id, message_batch.processing_status)
```

Underneath, this call uses `POST /v1/messages/batches`. Code that previously read a reply straight after each call has to move to a later stage, which uses `message_batch.id` to find the batch again. The `processing_status` field reports where the batch currently stands.